A furniture-assembly helper shows small icons beside each chat turn according to the kinds of blocks inside it. Its TypeScript assumes that any body that isn't a string must be an array. For a `BetaMessageParam` in `@anthropic-ai/sdk` v1 (Claude API version `2026-10-21`), a third case exists: `content` can be `undefined`, because it is optional on the beta system message type.

Testing for an array handles both the string and the missing case:

```typescript
// Before v1
const types =
  typeof message.content === "string" ? [] : message.content.map((block) => block.type);

// v1
const types = Array.isArray(message.content) ? message.content.map((block) => block.type) : [];
```

Type annotations are affected as well. `BetaMessageParam["content"]` now includes `undefined`, so a function that only deals with the body of a user or assistant message should use `BetaMessageContentParam`.